**Our company sends all AI traffic through Amazon Bedrock and nobody here has a Claude login. Does that rule out the Claude add-in for PowerPoint?**

No. Claude for PowerPoint, the add-in that brings Claude into PowerPoint, can be deployed by your admin without individual Claude accounts when your organization routes AI traffic through a third-party platform. Four routes qualify: Amazon Bedrock, Google Cloud Vertex AI, Microsoft Foundry, or an LLM gateway. Since you're on Bedrock, ask your admin to deploy the add-in that way. With this setup, the models available in the add-in come from Bedrock and your admin's configuration rather than from Claude.ai model access settings. The guide "Use Claude for M365 with third-party platforms" has the details.